`managed-agents-2026-04-01` is the beta identifier for Claude Managed Agents. When an environment (the container template that a session needs) is created through the SDK, the SDK adds this beta automatically. The TypeScript call therefore carries only the environment's own fields:

```ts
const env = await client.beta.environments.create({
  name: "my_env",
  config: { type: "self_hosted" },
});
```

No beta value has to be written into these arguments.